A self-written summary is off limits on a Claude API message thread when threshold compaction (beta, `compact_20260112` edit) returns a `compaction` block with `null` content while an async tool call is running. A thread begun from your text would not contain the call, leaving its later results with no call to answer. Two routes preserve the call: repeat the same request, or send the full conversation without `thread`. When `stop_reason` is `"refusal"`, take the second route.